A customer setting up its own Amazon S3 bucket for Claude Platform's Enterprise Frontier Safeguards (EFS) should not deploy the CloudFormation template that Anthropic publishes for reading. That copy has `o-xxxxxxxxxx` where Anthropic's AWS organization ID belongs, so its use is limited to examining the policies. Only the file offered by the Claude Console's **Connect storage** dialog box gets run. Anthropic's access is divided among seven IAM roles, where `${RoleDigest}` is filled in by the template: `anthropic-efs-${RoleDigest}-ingest`, `anthropic-efs-${RoleDigest}-read`, `anthropic-efs-${RoleDigest}-maintenance`, `anthropic-efs-${RoleDigest}-media-erasure`, `anthropic-efs-${RoleDigest}-verify`, `anthropic-efs-${RoleDigest}-transcripts` and `anthropic-efs-${RoleDigest}-review`.